**A `403` when opening the MCP Inspector by hostname**

Reaching MCP Inspector v2 under an unrecognized hostname returns `403`, even for `GET /`. This defends against DNS rebinding, where a hostile page would otherwise load the Inspector's HTML and read its API token. Loopback names, IP literals, the bind host and `ALLOWED_ORIGINS` hostnames are accepted. Another hostname is accepted once it is listed in `MCP_INSPECTOR_ALLOWED_HOSTS`. The mechanism is the backend's `Host` header allow-list, applied before all routes.